**Email to the capacity owner: what changes when we leave Claude Opus 4.6**

Hi Tomás,

Our document agent is moving from Claude Opus 4.6 to Claude Opus 5.6 on the Claude API, and four points affect your numbers.

First, leave Priority Tier out of the plan. We have a commitment, and anyone with one who runs Claude Opus 4.8, 4.7, 4.6, 4.5 or 4.1 has to plan Claude Opus 5.6 capacity without it. That step isn't listed for Claude Opus 5.5, Claude Opus 5 or the Sonnet starting models, so the team on Claude Opus 5 won't have seen it.

Second, our volume is heavy, so it should shift to Claude Opus 5.6 gradually. That guidance holds for heavy Claude API traffic regardless of the previous model.

Third, the old token figures need headroom. The per-token price is lower than on Claude Opus 4.6, yet the same text can take more tokens, so limits and estimates must allow for higher counts. We send scanned pages as images, which means rechecking costs and coordinates too. On the engineering side, we're replacing forced status messages with progress updates. Those three items apply only when the starting model is Claude Opus 4.6, 4.5 or 4.1.

Fourth, we intend to try task budgets once we've migrated. The feature is in beta and is suggested for agentic work coming from Claude Opus 4.8, 4.7, 4.6, 4.5 or 4.1, a group that includes us.

Could you send a revised forecast that reflects the first three points?

Thanks,
Lena